**Q: Do I always have to send the container ID back when using PTC?**

Only in stateful workflows. Programmatic Tool Calling (PTC) in the Claude API runs Claude's tool-calling code in a code execution container, and that container has an ID. A stateful workflow, such as a multi-step agent loop, passes the ID back with later requests. A single-turn workflow does not require it.

The agent in the Claude Cookbook tutorial of November 24, 2025 is stateful, so it includes the ID whenever one is defined. With the Python SDK, it adds this argument to its `client.beta.messages.create` call:

```python
extra_body={"container": container_id} if container_id else None
```

The variable `container_id` begins as `None` and is later filled from `response.container.id`.